Every request inside a Claude message batch carries both a label and the content of the message call. Suppose a developer using the Anthropic C# SDK wants `claude-opus-5-6` to answer "Hello" in at most 1024 tokens and wants to tag that request "req-1". In the Message Batches API, the model, token limit and messages go into the entry's `Params` object, while the tag goes into its `CustomID` string. The entry is then placed in `BatchCreateParams.Requests`.

```csharp
Requests =
[
    new() { CustomID = "req-1", Params = new() { Model = "claude-opus-5-6", MaxTokens = 1024, Messages = [new UserMessageParam { Content = "Hello" }] } },
]
```